`defaultShell`, `bashOutputMaxChars` and `bashEditDiffEnabled` are Claude Code settings for shell commands. `defaultShell` chooses whether Bash or PowerShell runs the commands you type with the `!` prefix. `bashOutputMaxChars` sets how much of a successful command's output Claude receives inline. Both can go in any settings file: user, project, local or managed. `bashEditDiffEnabled` records the files that changed while a Bash command ran, in every permission mode, and is limited to user or managed settings.